Subtitles for a film festival are drafted by a Java program that calls the Claude API. Its author wants the operator console to show two different messages: "the API rejected this scene" and "we never reached the API." At the moment, one `catch (Exception e)` block lumps both together.

The Anthropic Java SDK separates these cases by type. Every exception for an error response from the API extends `AnthropicServiceException`, so one catch of that class covers all of them. A connection failure also throws, as a subclass of the broader `AnthropicException`. Put the narrower class first:

```java
try {
    Message message = client.messages().create(params);
} catch (AnthropicServiceException e) {
    // The API sent back an error response.
} catch (AnthropicException e) {
    // Other failures, such as a connection failure.
}
```

A handler that catches only `AnthropicServiceException` lets connection failures pass through, which is the reason for the second block.